A two-person startup sells translation services, and its agents run through Google Cloud. Amara, the technical founder, has been tracking their runs in a spreadsheet that she updates by hand. She wants a terminal command that returns the real list.

List Sessions, a beta Managed Agents endpoint of the Claude API, returns it. On Google Cloud (Anthropic managed) the full curl command is:

```bash
curl https://claude.googleapis.com/v1/projects/$ANTHROPIC_GOOGLE_CLOUD_PROJECT/locations/global/workspaces/$ANTHROPIC_GOOGLE_CLOUD_WORKSPACE_ID/invoke/v1/sessions \
    -H 'anthropic-version: 2026-10-21' \
    -H 'anthropic-beta: managed-agents-2026-04-01' \
    -H "Authorization: Bearer $(gcloud auth application-default print-access-token)"
```

Amara sets `ANTHROPIC_GOOGLE_CLOUD_PROJECT` and `ANTHROPIC_GOOGLE_CLOUD_WORKSPACE_ID`, which fill in the URL path, and `gcloud` supplies the access token for the `Authorization` header. The response lists sessions in `data`, with archived ones excluded by default. When `next_page` is not null, she passes its value as the `page` query parameter to fetch more results.